Tomás is a clinical researcher who has never typed a prompt into an AI tool. His free time comes in short gaps between meetings, and he assumes any training on the subject expects programming skills or prior practice with chatbots.

AI Fluency for Scientists (beta), a course on Claude Academy, matches his situation. Its intended audience is working scientists in the life sciences, whether their work is at the bench, computational or clinical, and no AI experience is needed to begin. Each lesson takes between 2 and 7 minutes, so Tomás can complete one in a gap between meetings and return later for the next. Most of the lessons are hands-on exercises carried out in Claude, which means he learns mainly by trying things himself. There are 40 lessons, adding up to about 3 hours.